Web search is a tool in the Claude API that Anthropic launched on May 7, 2025. The tool allowed Claude to access up-to-date information from the web. For a developer, it is the feature to consider when a request made through the API depends on recent information that is published online.